No choice has to be made between the agent toolset and an MCP server's tools in Claude Managed Agents, because the second does not displace the first. With the Go SDK's beta API, an agent that needs both gets a two-element `Tools` slice. The first element holds a pointer to `anthropic.BetaManagedAgentsAgentToolset20260401Params`, the agent toolset's settings, and the next names a server declared in `MCPServers`. Their union variants are `OfAgentToolset20260401` and `OfMCPToolset`.

```go
Tools: []anthropic.BetaAgentNewParamsToolUnion{
    {OfAgentToolset20260401: &anthropic.BetaManagedAgentsAgentToolset20260401Params{
        Configs: []anthropic.BetaManagedAgentsAgentToolConfigParamsUnion{
            {OfWebSearch: &anthropic.BetaManagedAgentsWebSearchToolConfigParams{Enabled: anthropic.Bool(false)}},
        },
    }},
    {OfMCPToolset: &anthropic.BetaManagedAgentsMCPToolsetParams{MCPServerName: "github"}},
},
```